**Getting alerted when Claude Code waits for approval**

Two hook choices cover a pending approval. If the handler must run immediately as Claude asks to use a tool, register it on `PermissionRequest`. If it should alert you only after the request sits unanswered, a `Notification` hook fits: in terminal sessions it waits for roughly six seconds without typing, counted from the prompt's appearance and pushed back by every keystroke. It covers tool approvals and network requests from sandboxed commands, the latter from v2.1.246 in terminal sessions. The matcher for it is `permission_prompt`.